**Refusing plaintext Postgres connections for Claude apps gateway**

Requiring TLS on every connection to the gateway's database is handled on the server side in the worked AWS example of Claude apps gateway. The RDS for PostgreSQL 16 instance is created with a parameter group from the `postgres16` family, and one value in that group is changed so that unencrypted connections are turned away:

```bash
aws rds modify-db-parameter-group --db-parameter-group-name claude-gateway-db \
  --parameters "ParameterName=rds.force_ssl,ParameterValue=1,ApplyMethod=immediate"
```

The parameter responsible is `rds.force_ssl`, set to `1`.